**My Managed Agents session spans several requests and ends up in different traces. How do I see one session in my observability tool?**

Group by `anthropic.session.id`. With OpenTelemetry tracing for Claude Managed Agents (beta for both SDK and API spans, so names and attributes can change), the SDK's `anthropic.sessions.create` span records the session ID along with `gen_ai.agent.id`, `gen_ai.agent.name`, `gen_ai.request.model` and `anthropic.session.environment.id`. Every later span for that session, whether emitted by the SDK or by the Claude API, repeats the same `anthropic.session.id`.

Add the attribute to your own spans so one query returns them as well. In Python, after creating `session` inside your handler's span:

```python
span.set_attribute("anthropic.session.id", session.id)
```